**Quick check before I write integration code: has Claude Managed Agents gone GA, or is a beta header still involved?**

It has not gone GA. Claude Managed Agents is a beta feature, and its beta header value is `managed-agents-2026-04-01`.

The beta status applies on all four platforms that offer it: the Claude API, Amazon Bedrock, Claude Platform on AWS, and Claude Models on Google Cloud (Anthropic managed). Being offered on all four does not mean they behave identically. On Amazon Bedrock, for example, some of the security settings are unavailable or come with other defaults, so confirm those differences before you copy a configuration over from another platform.